**The `user-profiles-billing-2026-10-01` header on operator-paid requests**

`user-profiles-billing-2026-10-01` is the beta header for Linked billing, which lets a Claude Platform OAuth app bill Claude API requests to a customer's organization. Only requests that send `billing_policy` need it. When the app's operator pays by leaving `billing_policy` out, the header is optional, and the Python SDK's regular `client.messages.create` method works with the customer's user profile ID:

```python
import anthropic

client = anthropic.Anthropic()

message = client.messages.create(
    model="claude-opus-5-6",
    max_tokens=1024,
    messages=[{"role": "user", "content": "Hello, Claude"}],
    user_profile_id="uprof_01HV9Z",
)
```